**The `/claude-code/session-id` parameter**

`/claude-code/session-id` is an SSM parameter that shows the current agent session in Anthropic's archived `riv2025-long-horizon-coding-agent-demo`. It is the thing to check when the agent appears stuck or its session is stale. With the ID in place of `xxx`, the session can be stopped:

```bash
make stop-session SESSION_ID=xxx
```

The broader alternative is `make reset`, which clears everything.